**Glossary: measurement terms in a Claude cost-reduction search**

These terms come up when a team uses an eval to lower the cost of a Claude-powered app at equal or better quality.

**Noise bar.** A number that states how big a delta must be before it is believed. It is set before round 1 by running the unchanged baseline configuration repeatedly.

**Round-0 diagnostic.** A reading taken ahead of the model×effort walk, the step that compares combinations of model and effort setting. Its inputs are output-token share and turns per task, and both are read from the transcripts of the same baseline repeats that produce the noise bar.

**Build variance.** The variation that arises when the artifact being tuned is itself a stochastic generation, for example a built index or a wiki. A fixed prompt is not such an artifact.

**No-change rebuild control.** A rebuild of such an artifact with nothing edited. It measures build variance and has to be run before any edit to the artifact is judged.

**Named falsifier.** A statement in a round's proposal of the form "if X happens, the lever is dead", where a lever is the thing being changed. In one measured search, both round-2 cells landed just under their predicted intervals, the optimizer re-centered, and its round-3 falsifier cleanly showed that the prompt lever produced no win.

**Wiring receipts.** Proof that an eval arm (one configuration under test) was measured properly, including confirmation that usage fields are present for every case, from an eval surface that reports them. A result without wiring receipts is not evidence.